**Why Publish to org is missing and waiting requests are hidden in Claude**

When members of a Claude Team or Enterprise organization see no **Publish to org** option on their plugins, and publish requests that had been waiting are no longer shown, one setting can explain both. The waiting requests are only hidden for as long as publishing stays turned off. Check **Policy** in **Organization settings**: this is how the organization behaves with **Publishing** set to **Off**.